Watching a subagent's tool calls and results as they happen, from a remote client, depends on how the subagent is running. A background subagent, which is the default kind, exposes only its status. A foreground subagent has its calls and results streamed live. Claude Code introduced this live streaming to Remote Control clients in version 2.1.251 and left the status-only display for background subagents as it was.